# Pull request: rewrite the Claude API summarizer from Java to PHP

**What changes.** The summarizer moves from the Anthropic Java SDK to the Anthropic PHP SDK. Imports switch from the `com.anthropic.errors` package to the `Anthropic\Core\Exceptions` namespace.

**Names that carry over.** `BadRequestException` (400), `PermissionDeniedException` (403), `NotFoundException` (404), `ConflictException` (409), `ContentTooLargeException` (413), `UnprocessableEntityException` (422), `RateLimitException` (429), `GatewayTimeoutException` (504) and `OverloadedException` (529) are spelled the same in both languages.

**One rename.** The 401 handler caught `UnauthorizedException` in Java. PHP calls that class `AuthenticationException`.

**Behavior that does not carry over.** Please review these two replacements closely.

| Old Java catch | New PHP catch | Lost coverage |
| --- | --- | --- |
| `AnthropicIoException` | `APIConnectionException` | Connection dropped in mid-stream |
| `AnthropicException` | `APIException` | Connection dropped in mid-stream |

Java's I/O class handled a failed connection, a client timeout and a dropped stream. The PHP class handles only a failure before the response arrives or a client timeout. The catch-all classes differ in the same way: both take error responses, stream error events, timeouts and connection failures, but only Java's includes the drop.

**How the gap is closed.** A dropped PHP stream raises the HTTP client's own exception or nothing at all. This service uses Guzzle 7, where a connection reset raises `\RuntimeException`, and a server-side close ends the stream silently. Our `readSummary()` helper now returns whether a `message_stop` event was seen.

```php
try {
    $complete = readSummary();
} catch (\Anthropic\Core\Exceptions\APIException $e) {
    $complete = false;
} catch (\RuntimeException $e) {
    $complete = false; // connection reset with Guzzle 7
}
if (!$complete) {
    discardPartialSummary();
}
```